Human approval for potentially destructive tool calls and permissions set connector by connector are two controls available when all Model Context Protocol (MCP) and large language model (LLM) traffic passes through a single point. Runlayer, an AI security and enablement platform that runs on Claude, provides that single point. Its Claude Marketplace listing names the feature the MCP & LLM gateway.